An email arrives at a car-rental company saying that a check on its Claude-connected Amazon S3 bucket failed. The day before, an engineer had added a rule that moves files older than a month into archive storage.

That rule is the cause. A customer-owned bucket for Enterprise Frontier Safeguards (EFS), in beta on Claude Platform, fails both **Test setup** and Anthropic's daily check if someone adds a lifecycle rule that expires or archives objects. Turning on S3 Object Lock has the same result. The daily check runs once a day on each bucket that a workspace uses or that shows as **Draining**.

Only one way of changing the bucket's lifecycle rules is supported, which is setting `ReviewExpiryDays`. The engineer should take the archive rule back out, keep Object Lock off, and use `ReviewExpiryDays` for any later lifecycle change.